**Q: Surely lowering effort for one later message is harmless when thinking is off? I'd only be asking Claude to do less.**

Direction doesn't appear in the rule. On a model that enforces it, the Claude API rejects a per-message effort change that sets another level while thinking is off, so the conversation has to stay at the level already in effect. You get a 400 `invalid_request_error` that includes the words "effort cannot change when thinking is disabled on this model", and it closes by telling you to use the current effort or enable thinking.

"Disabled" in that wording also covers `"between_tools"`, the off value for Claude Sonnet 5.5. Either drop the mid-conversation change, or move to adaptive thinking by omitting `thinking` or sending `{"type": "adaptive"}`.